How does the platform know which secret goes with which request? A craft brewery's developer asks this while giving a batch-planning agent two logins on Claude Managed Agents: a token for an MCP tool server, and an API key that a command-line tool reads from `SUPPLIER_API_KEY`.

Both go into a vault, Anthropic's managed credential store, and each category has its own lookup key:

- MCP credentials (`mcp_oauth`, `static_bearer`) are keyed by the MCP server URL, `mcp_server_url`. The token is injected when the agent connects to that URL.
- Environment-variable credentials (`environment_variable`) are keyed by `secret_name`, the variable's name, here `SUPPLIER_API_KEY`.

URL matching ignores host casing, default ports and trailing slashes, but a different path, subdomain or non-default port breaks it, and with no match the connection is attempted unauthenticated. The `environment_variable` type is not yet supported on self-hosted sandboxes.